Before a law school clinic can rely on the `/legal-clinic:deadlines` plausibility checks for an Illinois matter, its supervisor has to supply the typical deadline ranges and the citations behind them. The place to do that is the Illinois bands file of the Claude for Law School Clinics plugin, which ships only as a placeholder structure. In Anthropic's claude-for-legal repository on GitHub, its path is `legal-clinic/references/plausibility-bands/IL.md`.